Anthropic's Code Modernization Playbook, in its chapter on real-world use cases for agentic coding tools like Claude Code, opens its treatment of integration modernization with a diagnosis: legacy integration patterns create significant maintenance burdens. It names two causes. Point-to-point integrations, in which systems are connected directly to one another, evolve into complex webs of dependencies. File transfer protocols, such as the FTP exchange of CSV files in the playbook's logistics example, struggle to meet real-time requirements.